Deciding when your developers move to a new model

An IT manager at a logistics company is a week away from giving two hundred developers Claude Code through Claude Platform on AWS. He wants model changes to happen on a date he announces, after his pilot group has tried the new version.

He should pin model versions before the rollout. Pinning means setting the environment variables behind Claude Code's model aliases, the short names such as `opus` and `sonnet`, to version-specific model IDs for the provider. The variables are `ANTHROPIC_DEFAULT_FABLE_MODEL`, `ANTHROPIC_DEFAULT_OPUS_MODEL`, `ANTHROPIC_DEFAULT_SONNET_MODEL`, and `ANTHROPIC_DEFAULT_HAIKU_MODEL`. With them set, he controls when users move to a new model.

The advice to pin first applies to five platforms: Amazon Bedrock, Google Cloud's Agent Platform, Microsoft Foundry, Claude Platform on AWS, and Claude Models on Google Cloud (Anthropic managed).